**Automatic pull request reviews, one fresh session per event**

Ingrid maintains a charting library and opens Claude Code by hand whenever a teammate's pull request changes. She wants reviews to begin without her, and wonders whether a second push would continue the first review's conversation.

A GitHub trigger on a Claude Code cloud scheduled task (formerly a routine, in research preview) fits. It starts a new session automatically whenever a matching event occurs on a connected repository that has the Claude GitHub App installed.

Sessions are not reused across events. Two updates to a pull request produce two independent sessions, so Ingrid writes the task's prompt to make sense for a single event by itself. Some pull requests don't start a session at all: those from forks never do, and by default neither does opening or updating a draft.